**`mv` fails while I'm swapping in the new `/etc/claude-desktop-ssh` folder on a Claude Desktop SSH host. One host says "Device or resource busy", and another won't overwrite the `.old` folder. Fixes?**

Each error needs one fix, and then you rerun the swap.

- **`mv` can't overwrite `/etc/claude-desktop-ssh.old`:** rename that folder.
- **`Device or resource busy`:** unmount what is mounted on the folder, and take it out of `/etc/fstab`.

In both cases, run the same three lines again as root in a terminal on the host, and look for `swapped` in the output:

```bash
test -d /etc/claude-desktop-ssh.new &&
mv -fT /etc/claude-desktop-ssh /etc/claude-desktop-ssh.old &&
mv -fT /etc/claude-desktop-ssh.new /etc/claude-desktop-ssh && echo swapped
```